**Getting from a union element to a concrete beta block in C#**

To reach the properties of one specific block kind in a beta Claude API response, narrow the element first. Every entry in the read-only `Content` list of a `BetaMessage` could be any of 18 variants, so the Anthropic C# SDK types them all as the discriminated union `BetaContentBlock`. Narrowing is done by the union's `TryPick*` methods, and an `if`/`else if` chain handles the kinds that matter to the program.

```csharp
foreach (BetaContentBlock block in resp.Content)
{
    if (block.TryPickToolUse(out BetaToolUseBlock? tu))
    {
        // tu.Input is available here
    }
    else if (block.TryPickCompaction(out BetaCompactionBlock? compaction))
    {
        // a compaction block
    }
}
```